**Options E and F in the ip-legal cease-desist skill**

Options E and F in the cease-desist skill of Anthropic's ip-legal plugin both go to outside counsel. E, pre-empting an incoming cease-and-desist with a declaratory judgment action or cancellation, fits when the recipient faces real business uncertainty, the claim is weak and its own forum helps. It creates a lawsuit and needs budget and leadership sign-off, so Claude is told to escalate and not draft. F, filing to cancel the sender's mark at the TTAB or invalidate their copyright registration, fits when the rights themselves are vulnerable, but is slow, expensive, public and separate from the dispute.